Does a program lose its reach if its key already works in every organization under a parent organization? It doesn't. Although creating a new key of that breadth calls for Centralized Management enrollment and a Claude Enterprise organization under the parent, keys that have the breadth today keep it. This holds for existing keys from either origin, claude.ai or the Claude Console.